**A skill that keeps showing up uninvited**

Mei, a DevOps engineer, wrote a Claude Code skill for incident postmortems. Its `SKILL.md` file has a `description` field that Claude matches requests against, and the skill now activates when she asks for an ordinary status update. She has been changing a word at a time and hoping.

Description tuning in the skill-creator plugin for Claude Code replaces the guessing with measurement. It works in three steps:

1. It generates should-trigger prompts and should-not-trigger prompts.
2. It measures the hit rate.
3. It proposes description edits when the skill activates on the wrong requests.

Mei installs the plugin in a terminal session with `/plugin install skill-creator@claude-plugins-official` and asks Claude to evaluate her skill with skill-creator. Triggering is only half of the check. Whether the output matches what she expects has to be measured separately.